**A date filter copied from another integration**

A developer adding a usage timeline to an IT admin portal reuses a query builder written for another vendor's API. It writes date filters with square brackets, and he assumes that a misspelled filter would at worst be skipped. Claude Platform's Compliance API answers with HTTP 400 `invalid_request_error`:

```text
Unknown query parameter: 'created_at[gte]'. Did you mean 'created_at.gte'?
```

The Compliance API does not ignore a query parameter that the endpoint does not define. It rejects the request and names the offending parameter in the message. When the name is a near miss, such as brackets where a dot belongs or an array filter missing its `[]` suffix, the message also suggests the defined name.

Here the fix is to rename the parameter to `created_at.gte` and resend. The endpoint's Compliance API reference page lists the names that it accepts.